Hunting for the class that sends requests, the developer of a Java knitting-pattern explainer looks inside the one Anthropic dependency in her build file and finds no logic there. The app still talks to the Claude API without trouble.

```kotlin
implementation("com.anthropic:anthropic-java:3.27.0")
```

The Anthropic Java SDK is made of three artifacts, and `anthropic-java` is the one without logic of its own. Its job is to depend on the other two and expose their APIs. `anthropic-java-core` holds the core SDK logic and does not depend on OkHttp. `anthropic-java-client-okhttp` does depend on OkHttp, and it exposes `AnthropicOkHttpClient` and `AnthropicOkHttpClientAsync`.

The single line above therefore gives her both sets of APIs. For the OkHttp client classes she should look in `anthropic-java-client-okhttp`, and for core logic in `anthropic-java-core`.